Bar prep, seed materials and study workflow are three groups in the study profile of the law-student plugin in Anthropic's claude-for-legal repository. Bar prep records which exam (UBE or state), the subjects in rotation, weak-subject flagging and MBE vs. essay cadence. Seed materials lists casebook paths, prior outlines, graded essays, old exams, MBE sets, syllabi and papers. Study workflow sets session length, the flashcard Leitner bucket schedule, exam forecast cadence and cold-call prep timing. All three can be changed with `/law-student:customize`.